To accept, decline, or tentatively accept an Outlook meeting invitation on a user's behalf, Claude calls `outlook_respond_to_event` in the Microsoft 365 connector. Putting a new event on the calendar uses `outlook_create_event`, changing one uses `outlook_update_event`, and removing one uses `outlook_delete_event`. In an organization that has enabled write tools, all four actions on a work or school account depend on the same delegated permission, `Calendars.ReadWrite`.